Checking citations takes time, so Anthropic's claude-for-legal law-student plugin sorts them into tiers to direct that effort where it counts. Citations pulled through a research connector are labeled with their origin and are traceable. Those produced from the model's own knowledge or found by web search need confirmation against a primary source before anyone depends on them, and the plugin marks them `[verify]` or `[verify-pinpoint]`.